**Question:** My colleague says voice input in Claude Code only understands ten languages. I'd love to dictate in Polish, and a friend wants Danish. Are we out of luck?

**Answer:** Your colleague's count predates March 2026. Claude Code 2.1.69, released March 5, 2026, added voice speech-to-text (STT) support for 10 more languages, which brought the total to 20 as of that release. Polish and Danish were both among them. The full list of additions was Russian, Polish, Turkish, Dutch, Ukrainian, Greek, Czech, Danish, Swedish and Norwegian. To confirm that your install is 2.1.69 or newer, run `claude --version`.